A power cut took down the computer at a veterinary clinic's front desk while a Claude agent was waiting on appointment changes. Once it is back up, the scheduling program needs to know which requests are still open.

With Claude Managed Agents the paused session can tell it. The appointment functions are custom tools, run by the clinic's program. After reconnecting, the program finds the latest `session.status_idle` event and reads `stop_reason.event_ids`, which lists the calls to answer.

Not every entry should run. The program skips a call whose thread has terminated, and one that already shows a result the program didn't send. A call it approved earlier still shows `ask`, so it checks the session's events for its confirmation and sends only the result. If the agent uses async tools, the latest idle event might not list a waiting call, so the list can be incomplete.